Nine tools make up the published tool list of one cryptocurrency data plugin for Claude. Two have price in their names, `get_mark_price` and `get_index_price`. Four form plural and singular pairs: `get_instruments` with `get_instrument`, and `Get_tickers` with `Get_ticker`. The remaining three are `get_trades`, `Get_candlestick` and `Get_book`. All nine belong to the Crypto.com plugin in the Claude marketplace, whose listing at claude.com/marketplace/plugins/crypto-com describes real-time price quotes, order books, conversions and candlestick charts for cryptocurrency tokens from Crypto.com.